**`azure-prod-tenant`: an example Entra issuer record**

`azure-prod-tenant` is an example Anthropic federation issuer for a Microsoft Entra tenant that issues v2.0 tokens:

```json
{
  "name": "azure-prod-tenant",
  "issuer_url": "https://login.microsoftonline.com/<TENANT_ID>/v2.0",
  "jwks": { "type": "discovery" },
  "max_jwt_lifetime_seconds": 7500
}
```

The record represents one tenant, so every additional tenant federated to the Claude API needs a record of its own. `jwks` uses discovery mode since Entra publishes an OIDC discovery document at the tenant-specific issuer URL. These values hold in the Claude Console wizard and in the Admin API alike.